**We might use both of the Google Cloud options for Claude. Will our token-counting code need two different auth setups?**

The authentication header is the same on both. Claude's Token Count API, which counts a Message's input tokens without creating it, has two Google Cloud routes: Anthropic managed, on `claude.googleapis.com`, and Google managed, on `aiplatform.googleapis.com`. Each one authenticates with this header:

```bash
-H "Authorization: Bearer $(gcloud auth application-default print-access-token)"
```

The example URLs for both routes also use `locations/global`. Other parts do differ, so keep them separate in your code. The Anthropic managed URL includes a workspace ID and ends in `/invoke/v1/messages/count_tokens`, and its request sends an `anthropic-version` header. The Google managed URL ends in `count-tokens:rawPredict`, and its request puts `anthropic_version` in the body.